**I own three services that call the Claude API and they're all going to Claude Opus 5.5. What's the quickest way to triage which ones need work for preserved thinking?**

Ask one question per service: between two requests of a conversation, does its harness (the code that assembles the request) change earlier turns, the system prompt or the tool list? Claude Opus 5.5 ties each `thinking` block's `signature` to those three parts, so they are what the API compares when the transcript comes back. Count indirect changes too, such as different bytes behind a URL, an unpinned MCP tool list or a proxy. A service that changes none of the three has nothing to migrate, and you can stop there. Any service that answers yes needs the migration.